The Claude Code mods in the anthropics/claude-code-playground repository, `blast-radius`, `replay-theater` and `token-weather`, have a version requirement: they need Claude Code 2.1.287 or later. In those versions, mods load by default. A mod is a plugin with a hooks module that can change what Claude Code does and draw its own UI.